**Q: Batch result says `succeeded`. Where's Claude's actual text? Using the TypeScript SDK.**

For a successful result from the Claude Message Batches API, the response message is at `result.result.message`. Its `content` is a list of blocks, so you loop over it, keep the blocks whose `type` is `"text"`, and read `block.text` from each. Below, `client` is an `Anthropic` instance from `@anthropic-ai/sdk` and `messageBatch` is the batch you created:

```typescript
for await (const result of await client.messages.batches.results(
  messageBatch.id,
)) {
  if (result.result.type === "succeeded") {
    for (const block of result.result.message.content) {
      if (block.type === "text") {
        console.log(`[${result.custom_id}] ${block.text}`);
      }
    }
  }
}
```

The doubled `result.result` is intentional: the outer object holds `custom_id`, and the inner one holds the outcome.